**Kill switch for a misbehaving agent?**

*Risk detection flagged it, self-hosted Claude Managed Agents, and I'm the admin. I want it halted before I edit anything.*

Use **Pause agent**. The button is on the page that lists the agent's risk detection findings, and you confirm after clicking it. The pause stops the agent's running sessions and blocks new ones, so you can apply the fix and update existing sessions while nothing is running.

Know the cost before you confirm: pausing ends the sandboxes of all the agent's sessions, and resuming the agent later doesn't bring them back. Pausing is optional, so you can also apply the fix without it.